To confirm that a newly uploaded custom skill works as expected in Claude, run it against a few different prompts. Custom skills are the ones users build themselves to teach Claude their workflows. For a brand guidelines skill, one prompt could name it explicitly, as in "Use my brand guidelines skill to create a presentation," while another describes the task without naming it. Anthropic lists this practice under the heading "Test your skills."